Light and Medium are two of the categories into which Zoom's main REST API sorts its endpoints for rate limiting. According to the "Rate Limiting Strategy" guide in the Zoom plugin for Claude, Light requests are capped at 4/sec and 6,000/day on Free, 30/sec on Pro and 80/sec on Business+. Medium requests are capped at 2/sec and 2,000/day on Free, 20/sec on Pro and 60/sec on Business+. The label Business+ covers Business, Education, Enterprise and Partners accounts.